Whatever a modernization build leaves behind is only a claim that the new code matches the old, and a claim needs to be re-run before it counts. For that reason, once `transform`, `uplift` or `reimagine` has finished in the code-modernization plugin for Claude Code, the advice is to open a fresh session where possible and do the re-running there. The plugin's command for this step is `/code-modernization:modernize-verify`.